The agent loop is a part of the implementation that each Claude build path treats in its own way. With the Messages API, the loop is code that the developer writes. The Claude Agent SDK provides the loop, and it runs inside a process operated by the developer. On Claude Managed Agents, Anthropic hosts the loop, along with tool execution and the runtime. These three arrangements run from the most developer control to the most work offloaded to Anthropic.